**Q: I'm creating an Enterprise Admin API key for a job that adds plugins to a Claude Tag Bundle. I assumed it needs a plugin scope as well as the Claude Tag one. What's the minimum?**

For the add itself, `write:claude_tag` alone is enough. A Claude Tag Bundle gives Claude tools in the Slack channels and workspaces it's attached to, and that one scope lets a key add a plugin to it.

The other scopes cover neighboring steps. `read:claude_tag` reads the Bundle's current plugins, and `read:plugins` finds your organization's plugin IDs. Your job will probably want the read scope too, because an update replaces the whole list and should start from a fresh read. The Claude Tag API is in beta and available to Claude Enterprise organizations only.